Sometimes you need to know what your resource files would do to Claude API resources while leaving those resources untouched. For example, after editing an agent's Markdown file you might want to read the field-by-field diff and stop there. The `ant` CLI (1.30.0 and up) supports this preview: `ant apply --dry-run` outputs the plan in full detail, then quits with no changes made.